The `type` field of the `BetaManagedAgentsDeleteSessionResource` object has one fixed value, `"session_resource_deleted"`. That object is the confirmation returned by the Claude API's Delete Session Resource endpoint, a beta endpoint that removes a resource from a Managed Agents session. In the response JSON the field reads:

```json
"type": "session_resource_deleted"
```

The value does not vary with the session or resource involved.